An engineering manager suspects slow shell commands are dragging out Claude Code sessions and wants numbers from the LLM gateway.

The `x-claude-code-prev-tool-durations` gateway hint header reports the measured run time of the tool calls whose results a request carries. Claude Code sends it on the next request of the same conversation after a batch of tool calls, from the main session or a subagent:

```http
x-claude-code-prev-tool-durations: Bash=742;Read=9
```

The format is `<name>=<ms>;<name>=<ms>`, with one entry per tool call that ran, in the order its result was collected, in whole milliseconds. To parse it, split on `;`, then on `=`, and percent-decode each name. Claude Code sends at most 32 entries and 4 KB, keeping the first entries.

The header needs v2.1.273 or later and, at a custom base URL, `CLAUDE_CODE_GATEWAY_HINT_HEADERS=1`.